The IronFlock connector for Claude names four groups of intended users in its marketplace listing: engineers, production teams, system integrators and developers. According to that listing, IronFlock bridges the gap between AI and industrial operations, and these users rely on it to interact with their connected infrastructure through Claude.